To find out how soon a deprecated Model Context Protocol feature could leave the specification, let its minimum deprecation window (the months it is required to remain Deprecated) run out, then take the first revision that is released as Current at that point or later. The feature becomes eligible for removal in that revision, although nothing forces removal then, and it can remain in the Deprecated state well beyond it. SEP-2596, a Final SEP created on 2026-04-17, calls this point the feature's earliest removal.